The DCF command in the financial-analysis plugin of Anthropic's anthropics/financial-services repository pairs five outputs of the comparable company analysis with inputs to the discounted cash flow model. Peer median EV/EBITDA sets the terminal exit multiple range, and the peer 25th-75th percentile EV/EBITDA sets the sensitivity analysis range. The peer median growth rate is the benchmark for revenue assumptions, the peer median EBITDA margin is the target margin in the terminal year, and the peer median P/E is used to cross-check the P/E that the DCF implies.